# Reading a per-message effort request line by line (Python SDK)

The request below runs on Claude Opus 5.6 and uses per-message effort, a Claude API beta feature that changes the effort level partway through a conversation.

```python
client = anthropic.Anthropic()

response = client.beta.messages.create(
    model="claude-opus-5-6",
    max_tokens=4096,
    output_config={"effort": "high"},                                          # A
    messages=[
        {"role": "user", "content": "Plan a migration from SQLite to PostgreSQL in three short steps."},
        {"role": "assistant", "content": "1. Export the SQLite data. 2. Create the PostgreSQL schema. 3. Import the data and verify row counts."},
        {"role": "system", "content": [], "output_config": {"effort": "low"}},  # B
        {"role": "user", "content": "Summarize the plan in one sentence."},     # C
    ],
    betas=["mid-conversation-output-config-2026-07-01"],                       # D
)
```

**Line A** holds the top-level effort value. It remains `high` and is not edited when the level changes.

**Line B** makes the change. It is a `system` message whose `content` is empty and whose `output_config.effort` names the new level, `low`.

**Line C** is where `low` begins. Line B follows an `assistant` turn, so the new level waits for the next `user` turn with new input, which is this routine request for a summary. Swapping lines B and C would put the `system` message directly after a `user` turn with new input. In that position, Claude's reply to that same turn uses the new level, so the summary would again be written at `low`.

**Line D** sends the required beta header. Without it, the API rejects the request with a 400 error of the form `messages.N.output_config: Extra inputs are not permitted`. `N` is the index of the `system` message in `messages`. Counting from zero, line B is at index 2, so the error would read `messages.2.output_config: Extra inputs are not permitted`.